**Telling file reads from file changes**

A website-building assistant lets Claude adjust a site's configuration in a sandbox. The developer wants a timeline with entries such as "opened," "created," and "edited."

The Claude API's code execution tool reports each file operation as a `server_tool_use` block named `text_editor_code_execution`. Its `input.command` identifies the action and determines the other inputs:

| `command` | Other inputs |
| --- | --- |
| `view` | `path` |
| `create` | `path`, `file_text` |
| `str_replace` | `path`, `old_str`, `new_str` |

An edit looks like this:

```json
{
  "type": "server_tool_use",
  "id": "srvtoolu_01E6F7G8H9I0J1K2L3M4N5O6",
  "name": "text_editor_code_execution",
  "input": {
    "command": "str_replace",
    "path": "config.json",
    "old_str": "\"debug\": true",
    "new_str": "\"debug\": false"
  }
}
```

After every such call comes a `text_editor_code_execution_tool_result` block, whose `tool_use_id` equals the call's `id`. The timeline can label each entry from `command` and `path`, then attach the outcome by matching those IDs.